**Q: What output format does the grader use in the Claude Cookbook's RAG end-to-end eval?**

XML. In the "Retrieval augmented generation" guide (July 2, 2024), Claude 3.5 Sonnet acts as the judge. For every question, it compares the Generated Answer, which the RAG pipeline produced, with the Correct Answer, which is the reference. It returns a `content` element that holds an `explanation` element and an `is_correct` element set to `true` or `false`:

```xml
<content>
<explanation>The Generated Answer is correct. ...</explanation>
<is_correct>true</is_correct>
</content>
```

The explanation gives the reasoning in prose, such as which key points matched or which detail was missing, and `is_correct` carries the verdict itself.